A real-ale festival has two programs that ask Claude for tasting notes: a simple script for the organizers and an async web service for visitors. Both should show words as they arrive.

In the Anthropic Python SDK, `stream.text_stream` yields Claude's text piece by piece in either style. The organizers' synchronous script uses `with` and `for`:

```python
with client.messages.stream(
    model="claude-opus-5-6",
    max_tokens=64000,
    messages=[{"role": "user", "content": "Write tasting notes for a stout"}]
) as stream:
    for text in stream.text_stream:
        print(text, end="", flush=True)
```

The web service uses an async client, with `async` added in both places:

```python
async with async_client.messages.stream(
    model="claude-opus-5-6",
    max_tokens=64000,
    messages=[{"role": "user", "content": "Write tasting notes for a stout"}]
) as stream:
    async for text in stream.text_stream:
        print(text, end="", flush=True)
```

The arguments are identical. In the `print` call, `end=""` joins the pieces without line breaks, and `flush=True` shows each one immediately.